**Q: I'm nervous about installing Claude for Small Business. If I run the payroll or bill workflows, will it start sending payments and emails on its own?**

No, not until you allow it. Every workflow in the Claude for Small Business plugin starts in approval mode, which means Claude drafts and stages the work while nothing sends, posts, or pays until you say so. You approve every step that touches money or customers. After you come to trust a particular workflow, you can choose to let it run on its own schedule, but that is a decision you make rather than the starting behavior.